The page footer of the S&P Global plugin's earnings-preview-beta report template holds two lines. The first is the disclaimer "Analysis is AI-generated — please confirm all outputs". The second credits the data to S&P Capital IQ and Kensho and gives the date, which appears in the template as a placeholder to be filled in.

```html
<div class="page-footer">
  <div class="footer-disclaimer">Analysis is AI-generated — please confirm all outputs</div>
  <div class="footer-meta">Data: S&P Capital IQ, Kensho | [Month Day, Year]</div>
</div>
```